**Fallback credit and the models that support it**

Fallback credit lets a developer retry a refused request on another model without paying twice to cache the conversation. It is in beta under the header `fallback-credit-2026-07-01`. The supported models are `claude-fable-5-2`, `claude-mythos-5-2`, `claude-fable-5-1`, `claude-mythos-5-1`, `claude-fable-5`, `claude-opus-5-6`, `claude-opus-5-5`, `claude-opus-5`, `claude-sonnet-5-6` and `claude-sonnet-5-5`. A refusal can carry a credit token, which the retry presents within 5 minutes. Once it is redeemed, the credit covers only the part that the first model read from its cache.